# Rerun, wait, log or ask: four recovery moves for Claude Code plugin messages

Some plugin messages in Claude Code call for a different action depending on where they appeared or on what you configured. This how-to sorts four of them by the move they need.

## Rerun or restart

When you see `<file>: changed while it was read`, note what printed it. If it came from `claude plugin validate`, run that command again. In any other case, restart the session.

## Wait, or edit to skip the wait

`Skipping connection (recent failure cached; retries automatically in 15 min, or edit the plugin config to retry now)` tells you that Claude Code remembers a recent failed connection and isn't trying again yet. Doing nothing leads to an automatic retry in 15 minutes. Editing the plugin config triggers the retry right away.

## Capture a log

For `Couldn't finish the checkout. Run with --debug.` on a plugin or marketplace, reproduce the failure with logging on:

1. Start a session with `claude --debug-file <path>`.
2. Repeat the install or update in `/plugin`.
3. Read the debug log at `<path>` to find the cause.

## Change it or ask

`hook was skipped. "<mod>" runs first and sent the event on past it.` names a mod that handled the event before the skipped hook. Open your user settings and look at `prependPlugins`. A mod that you listed there is the one to change. When the quoted mod isn't one you listed there, the question goes to your administrator.